A runbook author at an online chess coaching platform is drafting the section on Anthropic replacing its log signing key. The draft says to throw away all saved statements and start monitoring from zero on changeover day.

That step is unnecessary for the Access Transparency transparency log (beta, Compliance API). A rotation is a cutover: from some checkpoint on, the new key signs new checkpoints in place of the key it replaces. In a planned rotation, the new key appears in the `log_keys` array of `GET /v1/compliance/transparency_log/keys` before it has signed anything. Earlier keys remain in the array, so a checkpoint saved before the rotation keeps verifying.

The runbook can instead say: keep the saved checkpoint, keep the earlier keys, and pick the key for each signature by its `key_hash`. It should also compare any new key with Anthropic's published key fingerprints, since an unlisted key is not legitimate.